**Exercise with solution: repair a JavaScript documentation tool for Claude**

The function below serves a tool in an application that uses the Claude API. `rawInput` is the serialized JSON input of Claude's tool call, `pages` maps paths to text, and the returned string becomes the content of the `tool_result` block sent back to Claude. Find two defects.

```javascript
function runTool(rawInput, pages) {
  if (rawInput === '{"path":"guides/setup"}') {
    return pages["guides/setup"] + "\nNow summarize this in three bullets.";
  }
  return "No page found.";
}
```

**Defect 1: the comparison.** The condition depends on one exact serialization. Escaping of forward slashes and Unicode characters is not the same across Claude model versions, so this check can pass today and fail with a newer model. The text `guides\/setup` inside a JSON string, for instance, denotes the same value as `guides/setup` and would miss the match. Serialized input should never be string-matched; `JSON.parse()` (or `json.loads()` in Python) yields the value to compare.

**Defect 2: the appended sentence.** The request for three bullets is the developer's instruction, and it rides inside the tool's output. Claude's training leads it to handle instructions found in tool results as third-party content that may be untrustworthy. A tool result should consist of data alone.

**Solution.**

```javascript
function runTool(rawInput, pages) {
  const input = JSON.parse(rawInput);
  if (input.path === "guides/setup") {
    return pages["guides/setup"];
  }
  return "No page found.";
}
```

The corrected function matches either spelling of the path and returns only the page text. The summary request leaves this function and is delivered to Claude outside the `tool_result` content.